**We tried OpenSSH with Claude Desktop on Windows for a few weeks and are rolling back. Setting `sshTransport` to `builtin` puts everything back the way it was, right?**

No. The `builtin` value returns every host to Claude Desktop's built-in SSH client, but it reverses nothing that was written during the time the OpenSSH client was in use. Three things remain on the device: saved passwords, new entries in the user's `known_hosts` file, and tightened access lists on key files. The last item comes from Claude Desktop restricting who can read a private key file after a sign-in failed because `ssh` ignored that file. Also remove `sshClientPath` if it starts with `%LOCALAPPDATA%\`, or connections fail under `builtin`.